**What comes back from the Claude API's Get Workspace call? I want to write a sanity check for the response.**

The endpoint `GET /v1/organizations/workspaces/{workspace_id}`, from the beta organization workspaces group of the Claude API, returns a `BetaWorkspace` object. On success the HTTP status is 200 and the body is a JSON object whose `type` field is `"workspace"`. Those two things, the status code and the `type` value, make a simple check.

Here is a shortened excerpt of a successful body, with most fields omitted:

```json
{
  "id": "wrkspc_01AbCdEfGhJkLmNpQrStUvWx",
  "name": "Workspace Name",
  "type": "workspace"
}
```

The full object carries more, including `created_at`, `tags`, `data_residency` and `inference_data_privacy`.